**What `code-reviewer` returns**

The `code-reviewer` agent's output, as listed in the README of Anthropic's Feature Development Plugin, has four elements:

- critical issues (confidence 75-100)
- important issues (confidence 50-74)
- specific fixes with file:line references
- project guideline references

The same README, under the agent's focus areas, describes confidence-based filtering that only reports high-confidence issues ≥80, so both sets of numbers appear in its description of `code-reviewer`.